**Worked example: reading an MCP extension's maturity before and after SEP-3392**

Suppose a developer wants to know how settled a Model Context Protocol (MCP) extension is.

**Under SEP-2133, the earlier lifecycle.** The repository prefix sorted extensions into two kinds. `experimental-ext-` meant experimental, with no stability promise. `ext-` meant official, having graduated through an Extensions Track SEP (a formal MCP proposal). Maturity was not defined, so "official" gave the developer little to go on: maintainers could alter an official extension at any time without Core Maintainer review. The labels inside repositories did not help much, because they differed and had no defined meaning. `ext-tasks` marked schema snapshots "Stable" and "Development", `ext-auth` used `specification/stable/` alongside `specification/draft/`, and `ext-skills` published `specification/stable/`.

**Under SEP-3392, created 2026-09-25.** The developer reads the directory that holds the specification. Take these paths, where the extension names are illustrative:

```
ext-tasks/specification/experimental/partial-results.md
ext-tasks/specification/beta/steering.md
ext-tasks/specification/stable/tasks/
```

All three extensions share the `ext-tasks` repository, yet `partial-results` is Experimental, `steering` is Beta and `tasks` is Stable. If `steering` later advanced to Stable, its specification would sit under `specification/stable/` and the repository would still be called `ext-tasks`, because a stage change never renames a repository.

The word "stable" now has a defined meaning as well. An extension in `specification/stable/<name>` has passed a second Extensions Track SEP. Its protocol changes, approved by an Extension Maintainer, arrive only with a new core protocol revision, so the developer can count on unchanging behavior within one revision.